`succeeded`, `errored`, `canceled` and `expired` are the four outcomes that the `result` field can indicate for a request retrieved from the Message Batches API. An `errored` result comes with additional error information. Outcomes are reported per request because each request is processed independently: no data leaks from one to another, and a failure in one has no effect on the processing of the rest.